The skill-creator skill in Anthropic's claude-plugins-official repository gives Claude a rule for grading assertions, the checks applied to a test run's outputs. When an assertion can be checked programmatically, Claude should write and run a script "rather than eyeballing it". The skill offers three reasons for the advice: scripts are faster, they are more reliable, and they can be reused across iterations of the skill being tested.